A satellite imagery startup is renaming and consolidating its Google Cloud resources. Its automation has created a new encryption key and a new bucket, and the engineer wants a scripted way to point the project's Claude safeguards setup at them within the same pipeline run.

The data controls API is the scripted route. Added in beta on November 24, 2026, it sets the Cloud Storage buckets and Cloud KMS keys that Enterprise Frontier Safeguards (EFS) uses for a project on Google Cloud's Agent Platform. EFS is the Zero Data Retention offering in which encrypted copies of prompts and responses go to a bucket in the customer's own cloud account.

One step is outside the pipeline's control: setting a key or a bucket needs Anthropic's approval. The engineer should plan the consolidation around that approval.